For a hiking trip planner, a developer wants Claude to be able to call her weather function. She has been writing a separate description of its arguments by hand, and it drifts out of date whenever the function changes.

Tool use, also known as function calling, has helpers in the Anthropic Python SDK that define tools as pure Python functions. The `@beta_tool` decorator generates the tool schema from the function's signature and docstring, so the description comes from the code itself:

```python
import json
from anthropic import Anthropic, beta_tool

client = Anthropic()


@beta_tool
def get_weather(location: str) -> str:
    """Get the weather for a given location.

    Args:
        location: The city and state, for example, San Francisco, CA
    """
    return json.dumps({"location": location, "condition": "Sunny"})
```

She passes the decorated function in the `tools` list of `client.beta.messages.tool_runner(...)`, the SDK's beta-namespace helper that handles tool calls automatically.